**Exit code 2 and blocked actions in Claude Code hooks**

A tool call or prompt that gets stopped in Claude Code can be the work of a hook: exiting with code 2 blocks whatever action the hook ran for. If you need to know which installed plugin is responsible, read the end of the error. From v2.1.281 on, when the blocking hook belongs to a plugin and its stderr serves as the blocking message, the error finishes with `This hook comes from the <plugin> plugin.` Earlier versions left the plugin's name out. Disable or repair the plugin named there.